`web_search_20260209` and `web_fetch_20260209` change how the Claude API bills the code execution tool. If a request includes either one, or a later version of either one, code execution calls in that request have no additional charge. The standard costs for input tokens and output tokens still apply. Without one of these tool versions in the request, code execution is instead billed by execution time.